Installing or updating a plugin in Claude Code, the Claude desktop app, Claude in the browser, or a cloud session involves fetching the archive of the version served to the member. The compliance activity list at `GET /v1/compliance/activities` can show such a download, identifying the plugin with `plugin_id` and its marketplace with `marketplace_id`. The version is normally given in `plugin_version_id`, but a plugin older than version records leaves that field unset, so code reading the feed has to handle its absence. The activity type is `claude_plugin_downloaded`.